`ProspectorCompany` is the Common Room object that the account-research skill of the Common Room plugin, in Anthropic's knowledge-work-plugins repository, tells Claude to query when a company is not in the user's workspace. The lookup filters on `groupWebsite` with the `eq` operator and the company's domain. It requests six properties: `description`, `employees`, `revenueRange`, `subIndustry`, `technologies` and `location`. The skill insists on an exact match and warns against the `like` operator, which returns unrelated companies.